**Q: Those old turns never get sent again after the swap, so why would editing them during summarization matter?**

They still serve as the reference for a check. In on-demand compaction on the Claude API (beta `compact-2026-09-04`), nothing before the `compaction` block goes over the wire once you adopt it, that is, once a request starts with the block. The kept turns, however, are checked against the summarized messages as they stood when you sent the compaction request.

Treat that range as frozen from the moment the compaction request goes out until the block is adopted: no rewording, trimming or deleting. The conversation can continue in the meantime, by appending new turns to the full history.